A simulation specialist offers to spend a week of cluster time simulating the atomic motion of every shortlisted binder, expecting that the steadiest complexes will be the likeliest hits. Her team lead asks what the evidence is.

The authors of the thresholds reference in Anthropic's binder-gauntlet skill write that they know of no published evidence that molecular dynamics improves binder hit rate beyond the standard confidence and interface filters. Their direction is to "use it as a red-flag screen only."

This is a statement about what the authors know to be published. By contrast, the same reference credits AlphaFold2-type confidence filtering with raising wet-lab success roughly an order of magnitude over physics-only filtering. For this team, a simulation can flag a design as worrying, but a well-behaved trajectory is not grounds for expecting a higher hit rate.